**I've run SOC teams for years and distrust accuracy claims. How does eSentire check that its Claude agent reaches the right verdict?**

eSentire uses continuous production evaluation. Senior security operations center (SOC) experts independently review a sample of the same cases the agent has investigated, and alignment is measured on dimensions such as whether a compromise occurred, the severity classification, and the recommended response. Anthropic's case study reports that across more than 500 adjudicated outcomes, the agent on eSentire's Atlas platform, which runs Claude Opus 4.6, consistently achieved above 90% alignment with senior experts on the final verdict. Compared against junior analysts using the same methodology, the agent outperformed them.